A music licensing service reaches its rights database from Claude Enterprise over an MCP tunnel. The team tried moving to a new certificate authority (CA), ran into trouble, and went back to the old one. Days later a token leaks, and the engineer builds the list of CAs that should appear on the tunnel. She leaves off the abandoned CA, reasoning that the rollback retired it.

The leak check covers this reversal. If you went back to the old CA, and a proxy might still serve a certificate from the new one, add the new CA's fingerprint to the list. Proxies on added hosts count too.

Including it matters because the Owner compares the list with **Certificates** on the tunnel's page, and revoking a CA makes requests fail immediately on any install that still uses it.